**I'm new to this. Am I right that the atlasFindings plugin for Claude has something for looking at organizations in eSentire Atlas, and maybe child customers too?**

That is correct on both counts. The atlasFindings plugin on the Claude marketplace lists four tools whose names concern organizations and customers:

```
find_org_list
get_organization
get_organization_tree
verify_child_customer
```

Three of them refer to organizations: `find_org_list`, `get_organization` and `get_organization_tree`. The fourth, `verify_child_customer`, is the one named for child customers. These four sit among the 19 tools that atlasFindings provides for eSentire Atlas, next to its tools for tickets, findings, assets and vulnerabilities.